Event types in Claude Managed Agents normally follow a dotted `{domain}.{action}` pattern, for example `session.status_running`. Exactly one group breaks that pattern, and the same group is absent from the event list at `GET /v1/sessions/{id}/events` because it exists only on the live stream. These are the two live-preview events, named `event_start` and `event_delta`, which announce an upcoming event and carry its incremental text.